**Adding a value under an existing project tag key**

*I've got the ID of a project tag key and need to give it another value. I assumed I'd update the key object, but I can't find an update method in the Anthropic Python SDK.*

Values are their own sub-resource, nested under the key, so you create a value instead of editing the key. Pass the key's ID first and the remaining parameters after it:

```python
values = client.beta.organization.apps.project_tag_keys.values
new_value = values.create(project_tag_key_id, **params)
existing = values.list(project_tag_key_id, **params)
```

`create` sends POST /v1/organizations/apps/project_tag_keys/{project_tag_key_id}/values and returns a `BetaProjectTagValue`. To check which values a key already has, `list` sends GET to that same path and returns a `SyncPageCursor[BetaProjectTagValue]`. Both methods belong to the SDK's beta organization namespace, reached through `client.beta.organization` on your client object.